**The downtime handoff in breakdown-to-next-report**

The Claude for Manufacturing plugin, in Anthropic's `claude-plugins-official` repository, includes a skill named breakdown-to-next-report. It is the plugin's Chain 4, with two members. `breakdown-diagnosis` works out what is likely wrong with a stopped machine and owns the metric MTTR (mean time to repair). `daily-production-report` owns downtime cost visibility and prices downtime against the configured cost-per-hour every time it runs.

The skill describes the handoff between the two members as the chain's whole risk. Its rule is that `breakdown-diagnosis` emits a downtime record in exactly the shape that `daily-production-report` consumes, with no transformation step between them. That shape is defined in `../../shared/contracts/downtime-record.md`.

The reasoning starts from what the report already does. It reads downtime events from the MES (manufacturing execution system) or from the historian export, so a downtime log exists before any diagnosis arrives. A diagnosis record is a row in that same log and not a separate feed. Two different shapes would force the report to reconcile them, and reconciling two sources of downtime is how a stoppage gets counted twice or dropped.

Two fields carry weight across the handoff. The first, `safety_flagged`, is required, and an absent value is read as unknown rather than false. The second, `duration_minutes`, stays null for as long as the machine is down and is never set to zero, because in a log sorted by minutes a zero would put an ongoing outage at the bottom. When the report runs before the machine is back up, the record with its null duration leads the exceptions and is left out of the minutes ranking, and that exclusion is stated.